# Worked example: attributing and filing TRES plugin feedback

Suppose a user of the TRES Finance plugin for Claude Code writes, "I have an idea for a whole new skill." Nothing needs setting up before `tres-request-skill-update`, the plugin's feedback skill, can handle this: a TRES API token is enough.

The skill first has Claude establish who is submitting. It calls `get_viewer`, a TRES MCP tool that takes no arguments here, and reads the organization name from the response. Had that call failed, the flow would carry on with `"Unknown org"` as the submitter. A shell command then supplies the personal details for the record:

```bash
git config user.name && git config user.email
```

On a machine with git, the two lines of output map in order to `agent_name` and `agent_email`. On a machine without git, the skill substitutes the system username and leaves the email blank. Claude then tells the user, "You're connected as {orgName}. What feedback would you like to share?", with the organization name filled in.

After the user explains the proposal, Claude weighs it against the skill's seven categories: Bug report, Feature request, Improvement, New skill idea, MCP / data issue, Positive feedback and General feedback. A proposal for an entirely new skill belongs under New skill idea. If the user had instead described confusing documentation or a rough onboarding experience, the catch-all General feedback would apply.

The feedback is saved through the TRES MCP tool `save_ai_conversation_feedback`.